**I use vim keys in Claude Code and I've trained myself not to touch Esc in the agents screen because it wipes my prompt. Is there any way around that?**

That habit is out of date from Claude Code v2.1.239 onward. With vim editor mode on, that release changed `Esc` in the input of agent view, the research-preview screen for background sessions that `claude agents` opens. Pressing `Esc` there switches from INSERT to NORMAL mode and keeps the text you typed, which matches how the main Claude Code prompt behaves.

What you remember is the behavior before v2.1.239, when `Esc` cleared the input. The change applies when vim editor mode is turned on, so being on v2.1.239 or later with that mode enabled is all you need.